At 3 a.m. an on-call engineer gets an alert that says only "memory cleanup did not finish." He has nothing to go on, so the next day he rewrites the alert to carry a reason.

The cleanup is a dream, an asynchronous job created through `POST /v1/dreams` in the Claude API that reorganizes a memory store using past sessions. When a dream's `status` is `failed`, its `error` field describes the cause in two parts. The `type` is a code such as `timeout` or `internal_error`, and the `message` is a human-readable explanation. His alert can route on `error.type` and print `error.message`. For any status other than `failed`, including `canceled`, `error` is `null`, so the code should check `status` first. Create a Dream is a beta endpoint that needs `dreaming-2026-04-21` in the `anthropic-beta` header, and the Dreams API is in research preview.